**Leaked-token response versus compromise response**

The leaked-token response is the procedure for a Claude Enterprise MCP tunnel when none of the compromise cases applies. It gives way to the full compromise response, which shuts the tunnel down and replaces it, in cases that include these two. One is failing twice to revoke a leaked token. The other is finding, after checking the certificate authority (CA) fingerprint of each install, a CA or token on the tunnel that nobody can account for.